**Q: Claude's code navigation keeps failing instantly with "is still starting". I never set a startup timeout on my plugin's language server. Is it broken?**

Probably not; that message means the server hasn't finished starting. In a Claude Code plugin, an LSP server with no `startupTimeout` makes requests wait for it. Once startup has taken longer than `requestTimeout`, which is `60000` milliseconds unless you change it, Claude's LSP tool calls stop waiting and return the `is still starting` error right away. They keep returning it until the server is ready. To avoid the error, set `requestTimeout` in the server's `.lsp.json` or `lspServers` entry higher than the time the server takes to answer the initialize request.